Claude can tailor an interactive PDF form to different audiences. It can translate the form for global audiences, customize it for different user groups, or modify it for specific events. A sample request reads: "Create a Spanish version of this registration form, translating all labels and dropdown options while keeping the same structure and design." The user sends this as a follow-up prompt after the original form exists.